"Tool result shape" is the name that the MCP Core Primitives Working Group gives to one problem in the Model Context Protocol. The result contract mixes two things, format and audience, across `content`, `structuredContent`, `outputSchema`, and audience annotations. A second part of the problem is inconsistent advice: specifications, extensions, and host documentation give conflicting guidance on how results are handled.